# How to fetch a plugin marketplace with curl

These steps call the Get Plugin Marketplace endpoint of the Claude Plugins API from a shell. They work for Claude Enterprise organizations only. Claude Platform (Claude Console) organizations and organizations with HIPAA readiness enabled do not have this API.

**1. Set two variables.** Put the marketplace's ID, a string starting with `marketplace_`, in `MARKETPLACE_ID`. Put an accepted key, such as an Admin API key with the `read:plugins` scope, in `ANTHROPIC_API_KEY`.

**2. Send the request.** The ID goes in the path of a `GET` to `/v1/organizations/plugin_marketplaces/{marketplace_id}`.

```bash
curl https://api.anthropic.com/v1/organizations/plugin_marketplaces/$MARKETPLACE_ID \
    -H 'anthropic-version: 2026-10-21' \
    -H "Authorization: Bearer $ANTHROPIC_API_KEY"
```

**3. Keep the version header.** This command leaves out `anthropic-beta: ce-plugins-2026-09-01`, which the endpoint accepts but does not require. Whenever that beta header is absent, `anthropic-version` is mandatory.

**4. Read the result.** A sample 200 response looks like this:

```json
{
  "id": "marketplace_01HxQ3v9KpZ2mTn8RwLc4Ys7",
  "created_at": "2026-03-14T09:26:53.589793Z",
  "default_installation_preference": "auto_install",
  "last_sync_ended_at": "2026-03-14T09:26:53.589793Z",
  "last_sync_read_sha": "9fceb02d0ae598e95dc970b74767f19372d61af8",
  "name": "engineering-tools",
  "owner": {
    "type": "organization"
  },
  "source": "directory",
  "sync_status": "success",
  "type": "plugin_marketplace"
}
```

Here the marketplace is named `engineering-tools`, and its object `type` is `"plugin_marketplace"`. The `owner` is `{"type": "organization"}`, the `source` is `"directory"`, the `sync_status` reads `"success"`, and the `default_installation_preference` is `"auto_install"`. Those values belong to this one sample marketplace, so check the values in your own response.